Compliance Access Key scopes are set at creation and stay fixed for the life of the key. When the Claude Compliance API returns a 403 `permission_error` because such a key (`sk-ant-api01-...`) lacks a scope, there is no way to edit the key and grant it. Create another Compliance Access Key with the missing scope selected, point the integration at the new key, and resend the request.